The **Files changed** tab of a GitHub pull request is one of the places where Claude Code's Code Review surfaces findings. If a finding has a line but wasn't posted as an inline comment, it shows up in this tab as an annotation on the lines concerned. Open it when the title of the **Claude Code Review** check run says issues were found and you can't see inline review comments on the diff.